# Troubleshooting: my advisor pairing costs more and scores no better

**Setup.** You added the advisor tool (beta) to Claude API requests so that a smaller executor model can consult a stronger one. The bill went up and quality stayed flat or fell.

**Check the consult rate first.** The consult rate is how often the executor calls the advisor, and an advisor that is never called cannot help. Anthropic saw this on GPQA Diamond, where Claude Haiku 5.5 and Claude Sonnet 5.5 at their default effort never consulted a Claude Opus 5.5 advisor. Scores stayed within run-to-run noise while cost per question rose 12% for Haiku 5.5 and 25% for Sonnet 5.5. On Chartography, Claude Opus 5.5 at `low` called its Claude Fable 5.1 advisor on 1 of 300 tasks and finished 7 points below the executor alone.

**Why an idle advisor costs money.** The tool's definition adds about 1,000 prompt tokens to each request. Short, single-request tasks feel this most. A multi-turn loop with prompt caching pays the cache-read price for the definition after its first request.

**Fixes to try:**

1. Add a system prompt that asks for consultations, then measure again. It may not work: on 20 SWE-bench Pro problems, the suggested prompt made no clear difference for Claude Sonnet 5.5.
2. Put the executor's effort back if you recently lowered it. On earlier models, one pairing consulted on most SWE-bench Pro tasks at default effort and on few at lower effort, and then scored below the executor alone at its default.

**If consultations happen and nothing improves.** The advisor can pass along only capability that the executor lacks, so check whether a real gap exists on your tasks.